AI Fluency for Scientists is a course on Claude Academy, currently labeled beta. It is a structured program that teaches scientists how to approach their work in an AI-fluent way. The course contains 40 lessons and takes about 3 hours to work through. Finishing it does not earn a completion badge.